# Test plan: cases for a TypeScript `isAllowed` function

This plan exercises the check behind a `urlPolicy`, the function that vets `navigate` URLs in the TypeScript SDK's beta browser toolset. The function is an example and isn't production grade.

```typescript
const ALLOWED_HOSTS = ["example.com", "iana.org"];
const SCHEME_PREFIX = /^[a-z][a-z0-9+.-]*:/i;

function isAllowed(url: string): boolean {
  if (url.toLowerCase() === "about:blank") {
    return true;
  }
  const withScheme = SCHEME_PREFIX.test(url) ? url : `https://${url}`;
  const parsed = URL.parse(withScheme.replaceAll("\\", "/"));
  const host = parsed?.hostname ?? "";
  const listed = ALLOWED_HOSTS.some((name) => host === name || host.endsWith(`.${name}`));
  return (parsed?.protocol === "http:" || parsed?.protocol === "https:") && listed;
}
```

| Input | Expected | Rule under test |
|---|---|---|
| `About:Blank` | allow | case is ignored for `about:blank` |
| `iana.org` | allow | `https://` is added first |
| `http://www.iana.org` | allow | the host ends with `.iana.org` |
| `https://fakeiana.org` | refuse | no dot precedes the name |
| `https://other.test\@example.com` | refuse | the host parses as `other.test` |
| `javascript:alert(1)` | refuse | scheme |
| `file:///etc/hosts` | refuse | scheme |

The backslash row matters because a browser reads `\` as `/` in a web URL. A policy should parse as the browser does, and a plain string split can report the wrong host.

The scheme rows matter because the SDK checks no scheme, which leaves refusing them to your driver code. A `file:` URL exposes files on the browser host, a `javascript:` URL executes in the current page even with `javascript_exec` off, and egress rules stop neither. Add rows for `view-source:` and `data:`.

One more test belongs to the driver, the class that operates the browser. A model such as `claude-opus-5-6` can write a bare host, and `navigate` receives it unchanged. Confirm that the driver adds the scheme with the same `SCHEME_PREFIX` test, so the URL that opens is the URL that was checked.